**Putting a firm ceiling on what one Claude request writes**

A developer who needs Claude to stop at a fixed length sets a single number that includes both the reasoning and the answer:

```json
{"max_tokens": 8000, "thinking": {"type": "adaptive"}}
```

On a model with adaptive thinking, such as Claude Opus 4.8, 6,000 tokens of thinking would leave 2,000 for text. The `max_tokens` ceiling applies separately to each request of a tool loop. A request that uses server tools can report more than 8,000 in `usage.output_tokens`, as the model may run several times within it.